**Q: Go SDK for Claude: what are my options for defining a tool, and do I need to spell out the generic type each time?**

The `toolrunner` package in the Anthropic Go SDK has three constructors. Each one produces a `BetaTool`, a value that combines the tool definition with its execution handler:

- `NewBetaToolFromJSONSchema` generates the schema from a struct with `jsonschema` tags. This is the recommended option.
- `NewBetaToolFromBytes` takes the JSON schema as bytes.
- `NewBetaTool` takes an explicit `BetaToolInputSchemaParam`.

You can leave the generic type parameter out. It is inferred from the signature of the handler function that you pass, so a handler whose input parameter is a `GetWeatherInput` struct already supplies the type.